The stream returned by `client.messages.stream()` in the Anthropic TypeScript SDK exposes its response headers through `.withResponse()`, called on the stream itself. `.asResponse()` is not an option here. That method belongs to `APIPromise`, the promise that most SDK methods return, and this streaming helper doesn't return one.

```typescript
const stream = client.messages.stream({
  max_tokens: 1024,
  messages: [{ role: "user", content: "Hello, Claude" }],
  model: "claude-opus-5-6"
});
const result = await stream.withResponse();
```